# Decision Guide: Which Style Does a Cell Get Under the xlsx Skill?

The `xlsx` skill in the Excel demo of Anthropic's `claude-agent-sdk-demos` repository gives Claude rules for styling spreadsheet cells. For a cell in a financial model, the rules can be worked through as a series of questions.

**1. Is Claude updating an existing template?** If so, the template decides. Claude is to study its format, style and conventions, match them exactly, and never force standardized formatting onto a file with established patterns. Template conventions always override the skill's guidelines.

**2. Has the user stated other colors?** The skill's color standards hold only when neither the user nor an existing template says otherwise.

**3. What does the cell contain?** When the defaults apply, the contents determine the text color:

- If it holds a hardcoded input or a number users will change for scenarios, the text is blue, RGB 0,0,255.
- If it holds a formula or calculation, the text is black, RGB 0,0,0.
- If it links to another worksheet in the same workbook, the text is green, RGB 0,128,0.
- If it links externally to another file, the text is red, RGB 255,0,0.

**4. Is it a key assumption needing attention, or a cell that needs updating?** Such a cell gets a yellow background, RGB 255,255,0.

**5. Is the value hardcoded?** Then its origin must be documented, either in a comment or, at the end of a table, in the cells beside it. The pattern is "Source: [System/Document], [Date], [Specific Reference], [URL if applicable]", as in "Source: FactSet, 8/20/2025, Consensus Estimates Screen".